**I assumed endChat() is also the release call in Zoom's Contact Center SDK for Android. Is that so?**

No, the two jobs are listed separately. The Zoom plugin for Claude, a partner-built plugin in anthropics/knowledge-work-plugins, has an Android reference map of the Zoom Contact Center Android SDK. It puts two methods under "engagement control":

```
endChat()
endVideo()
```

Release is a group of its own in the map, with a single method:

```
releaseZoomCCService(key)
```

So `endChat()` and `endVideo()` are the engagement control methods, both shown without arguments, while `releaseZoomCCService(key)` is the release method and is shown taking a `key`.